**Keeping work identities out of personal Claude accounts**

Connectors link a Claude account to outside services such as Gmail and Slack. On the Claude Enterprise plan, an organization that has at least one verified domain can turn on a setting called "Restrict verified-domain connectors to your enterprise". While it is on, only Claude accounts inside the Enterprise organization can connect supported services using an email address on a verified domain. Attempts from any other Claude account are blocked. The aim is to stop company data from reaching personal Claude accounts through connectors, as a safeguard against accidents rather than a data loss prevention control.

Consider an employee with two Claude accounts, one registered with a personal email and one with a work email on the verified domain. With the setting off, she can sign in to the personal account and connect the Gmail account that she uses for work, which moves company information outside the organization's controls. With the setting on, that attempt fails, although the same work Gmail still connects from her work Claude account.

The rule runs in one direction. The same employee remains free to connect a personal service, such as her personal Gmail account, to her Enterprise Claude account.

Enforcement depends on the service being connected. During the connection process the service has to share the account's identity, so that Claude can confirm the email domain. If a service withholds that identity, Claude can't perform the check and the connection proceeds normally. This happens in a small number of cases even on supported connectors, with some Canva Education (.edu) accounts as one example.